A script that manages workspace rate limits for several Claude organizations can't reuse one group ID everywhere, because those IDs differ among organizations. In each organization, it should list limits through the Rate Limits API in the Admin API and take either the entry's `id` from the organization endpoint or the entry's `rate_limit_id` from the workspace list endpoint. That `rlt_...` string is what goes in the `rate_limit_id` position of the `POST` to `/v1/organizations/workspaces/{workspace_id}/rate_limits/{rate_limit_id}`.